Section 6.5 (Concomitant Therapy) of the NIH-FDA clinical trial protocol template, an asset of the clinical-trial-protocol skill in Anthropic's anthropics/healthcare repository, asks writers to describe how allowed concomitant therapy might affect the trial's outcome. The examples it gives are drug-drug interaction and direct effects on the study endpoints. It also asks how the independent effects of the concomitant and study interventions could be ascertained.